A warehouse-training chatbot vendor wrote one test procedure, "send trial prompts, watch our bucket", and now has two launches that don't match it. In the first, a separate workspace has been sending data to that bucket for months. In the second, the distributor being onboarded keeps its own bucket.

Claude Platform gives each situation its own way to verify Enterprise Frontier Safeguards (EFS). Watching for new objects under `slab/` or `safeguards-data/slab/` is the usual check when the platform holds the bucket, but two cases replace it. If another workspace already sends data to the platform's bucket, the vendor follows the "Check your setup" section of the EFS setup guide. If the customer holds their own bucket, the vendor uses the check for a linked workspace, the workspace that carries such a customer's requests.